**Delivering `sshHostProgramsPreinstalled`**

`sshHostProgramsPreinstalled`, the Claude Desktop on 3P (third-party deployments) key that makes SSH hosts run preinstalled Claude programs instead of uploaded ones, is MDM only and belongs to device management. The app ignores it in a bootstrap server's response, and the Admin Console does not offer it. Three cautions apply. Set in Windows machine policy, it hides all user policy. Switching it in either direction interrupts work. If no device policy can be read, the app may still upload its programs to the SSH host.